**Q: What goes in each entry of the custom tool lists for `web_fetch` URL sources on a Bedrock agent, and does capitalization matter? I'm on Anthropic's Terraform provider.**

Each entry has a required `name` string, which is the name of the tool, and capitalization does matter. This holds for both `only.tools` and `except.tools` under `web_fetch.url_sources.client_tool_results` in the `anthropic_beta_bedrock_agent` resource, the lists that include or exclude custom tools' results as sources of URLs that `web_fetch` may fetch. The name is compared exactly, so upper and lower case letters count as different. An entry that capitalizes the first letter will not match a tool whose name is written in lower case. Each name must be a custom tool in the same `tools` array.